Code that tests whether a key is present in a Claude API Messages response can't use that test to tell if a request opted in to cache diagnostics. Presence became constant in stages: on September 18, 2026 for requests sending the `cache-diagnosis-2026-04-07` beta header, where the key had previously been left out, and on September 23, 2026 for all `POST /v1/messages` responses. Check the value instead. It is `null` for a request that carried no `diagnostics` object. The response key is also named `diagnostics`.